**My agent has been going for hours, yet the Claude API reports `input_tokens` of only 4K. I thought that field was the whole prompt size. Did my history get dropped?**

That number alone doesn't indicate lost history. With prompt caching, `input_tokens` in the `usage` object counts only the uncached remainder, meaning the tokens processed at full price. A long-running agent can show 4K there because the rest of its prompt was served from cache.

To get the real prompt size, add all three fields. In Python:

```python
total = (response.usage.input_tokens
         + response.usage.cache_creation_input_tokens
         + response.usage.cache_read_input_tokens)
```

Here `cache_creation_input_tokens` counts tokens written to cache and `cache_read_input_tokens` counts tokens read from it. Check `total` when you want to know how large the prompt was.